A graduate student's Debian workstation has virtualization switched on and all the QEMU packages installed, yet starting a long Claude task produces "Claude doesn't have permission to use virtualization (/dev/kvm)".

The message comes from Cowork, the Claude desktop app's feature for longer agentic work, which in the Linux beta runs tasks in a virtual machine. Her account needs to belong to the `kvm` group:

```bash
sudo usermod -aG kvm $USER
```

Afterwards she logs out and back in, then launches the app again. Joining is needed even where `/dev/kvm` already works: some desktop environments grant the logged-in user access to `/dev/kvm` without the group, but Cowork also needs `/dev/vhost-vsock`, which only `kvm` group members can open.